**Telling the Claude Office add-ins which format a gateway speaks**

An IT team that routes Claude for Excel, PowerPoint, Word, or Outlook through its own LLM gateway has to declare how that gateway expects requests to look. Three API formats are supported, matching the ones Claude Code works with: the Anthropic format, the Bedrock format, and the Vertex format. The Anthropic format applies by default. The team states its choice in the add-in manifest with the `gateway_api_format` setting, using one of these lines:

```
gateway_api_format: anthropic
gateway_api_format: bedrock
gateway_api_format: vertex
```